A project in Claude Code Projects (public beta) can show **Let Claude access this project from elsewhere** as off and still be opened to Claude in your other projects. This happens when the setting reads off only because you left it untouched, or because you turned off access to the project in Claude Duet, and you then enable Claude Duet's **Access all my projects** switch. Projects opened that way remain open even after you disable the switch. Cross-project access exists on Pro, Max, and Ultra plans.